The `inspection-to-capa` skill in Claude for Manufacturing drafts the 8D, the eight-discipline report with sections D1 through D8, at step 6. It fills D1 to D5 and D7 from the evidence gathered in the chain. D6 and D8 are left as empty structured placeholders, because each of those needs a real-world outcome and a human signature.